**A plugin that is missing altogether**

Greta, a platform engineer, rolled out a deployment plugin. It works on laptops, but on the remote servers there is no trace of it, neither tools nor skills.

Claude Desktop normally copies plugins to the host of an SSH remote session, where the Claude Code engine runs. It doesn't copy a plugin at all in cases such as these:

- The plugin's manifest declares hooks, and either the plugin's hooks stay on the device or the device runs a version before Claude Desktop 20.3155.0.
- Only the device's Claude Code managed settings install the plugin and turn it on.
- The session starts through a launcher on the host that locates Claude Code itself and that the host's managed settings don't name.

Greta can check the app version, the install route, and the launcher. With a launcher that the host's managed settings name, hooks are copied.